**Is the Claude Admin API still under the beta namespace in the SDKs?**

*Our provisioning scripts call `client.beta.organization` for members and workspaces. Is that still the only way?*

Not since September 30, 2026. The SDK and `ant` CLI releases announced that day (Python SDK 1.10.0 and `ant` 1.37.0 among them) took a large set of Admin API methods out of beta. You now call them under `client.organization` in the SDKs and `ant organization` in the CLI. The set covers organization info, members, invites, workspaces, API keys, rate limits, service accounts, workload identity federation, customer-managed encryption keys, and compliance settings.

Your scripts' namespace hasn't gone away: those releases also keep `client.beta.organization` and `ant beta:organization`.